**`Notification` (Claude Code hook event)**

`Notification` hooks run when Claude Code sends notifications. The matcher is compared against the notification type, and leaving it out runs the hook for every type. Turning desktop notifications off doesn't stop these hooks: the `preferredNotifChannel` setting, even with the value `notifications_disabled`, changes only how you're alerted.

```json
{
  "hooks": {
    "Notification": [
      {
        "matcher": "permission_prompt",
        "hooks": [
          {
            "type": "command",
            "command": "/path/to/permission-alert.sh"
          }
        ]
      }
    ]
  }
}
```